`sora2-i2v` is the model that QuickDesign's UGC video pipeline uses in place of its default, `seedance-2.0-r2v`, when the user explicitly wants Sora 2 audio quality for a cinematic single shot of 4, 8 or 12 seconds. The QuickDesign skill says its native mix is cleaner. The tradeoff is that `audio_urls`, the audio reference that locks voice character across segments, is not available, so the voice-continuity strategy changes.